When Claude Desktop is used with a third-party provider, SSH sessions, which run Claude Code on a remote machine, start out disabled. Deploying one particular setting can enable them: the `sshHostAllowlist` key. For this reason, an organization on a third-party provider consults the third-party SSH guide first and deploys settings keys only afterward. The standard SSH admin procedure for users' computers assumes a different case, in which people sign in to Desktop with a Claude account.